# Design note: where calls can be interrupted when a Claude Enterprise MCP tunnel changes

The procedure for changing an MCP tunnel in Claude Enterprise deploys edited values or config files to a live tunnel stack (the proxy and the tunnel client) and aims for the fewest interrupted calls. This note lists the points at which service is still exposed.

**Draining.** A tunnel client that is shutting down refuses new requests and allows open calls up to 60 seconds to end. Work in progress is therefore given time, but the time is bounded.

**A single Docker Compose host.** Under the standard procedure, the old tunnel client stops before its replacement is up. From that moment the host accepts no new requests until two things have happened: the open calls have ended, and the new tunnel client has connected. Avoiding this gap takes the separate no-gap procedure, in which a second Compose project starts from the same directory before the first one stops.

**A stalled Kubernetes rollout.** A new pod counts as Ready once it is connected to Anthropic, and the change is finished when all new pods are Ready and the old ones are gone. If the new pods never get there, the remaining old pods are only temporary cover, since they serve until they restart and no longer. A stall needs an immediate correction.

**Network policy edits on Kubernetes.** The egress policy and the other `networkPolicy` values take effect on the pods that are already running, at once. A mistaken egress rule severs their connections ahead of any rollout check, so such an edit is checked before it is deployed.